A marketing coordinator runs a local Cowork session with every approval switched off so she is not interrupted. She asks Claude to turn a spreadsheet into a shareable page, and the step is refused. The spreadsheet sits in a folder she never added to the session.

Claude Code 2.1.268 changed this behavior. In local Cowork sessions set to skip all approvals, the Artifact tool refuses a local file outside the session's folders instead of reading it without asking. It also refuses a file behind a symlink, a link that points to a file stored elsewhere.

Adding a symlink to the spreadsheet would therefore not help. The file has to be inside one of the session's folders and not reached through a symlink, so she copies the spreadsheet there.